# Questions and answers: what carries over in Claude Code, and what doesn't

**I closed my session yesterday. How does Claude Code continue the conversation?**
It relies on the transcript, the conversation saved as a file. The default location is `~/.claude/projects/<project>/<session-id>.jsonl`, and Claude Code reads it back on resume, for example with `claude -c`. To see that conversation on screen, use the transcript viewer.

**Will a cloud session use the skills and settings on my laptop?**
It won't read `~/.claude/` on your machine. Cloud sessions start from a fresh clone of the repository. Your local CLAUDE.md, settings and skills are read by sessions that run on your machine.

**Can a subagent report what it found to my other terminal's session?**
No. A subagent, which is an assistant handling a delegated task in its own context window, lives within the session that created it. Its purpose is to run parallel research or to keep a big exploration away from your primary context. Separate sessions exchange findings through cross-session messaging.

**The repository ships allow rules in `.claude/settings.json`, yet they don't seem to apply. Why?**
Check workspace trust, the approval you grant a directory in the workspace trust dialog. Claude Code holds back part of what a repository provides until the directory is trusted. Project allow rules, which are permission rules that allow tool invocations, are one example. Marketplaces, the catalogs that list plugins, are another when they come from that settings file.